**Questions and answers: when work in a Claude project seems stuck**

These answers cover Projects, in public beta on Pro, Max, Ultra, Team, and Enterprise plans. A project has one project conversation, where Claude coordinates, and threads, which carry out individual tasks in the cloud or on your computer.

*Claude no longer answers in the project conversation. What should I do?*
Use **Restart Claude** in the Advanced section of **Project settings**. It restarts the project conversation.

*A thread stopped at a usage limit. Must I restart it by hand?*
That depends on **Continue threads automatically when usage limits reset**, in the General section. The setting is on by default, and while it is on, a thread or the project conversation that stopped at a limit goes on by itself when the limit resets.

*A banner has replaced the message box. Why?*
The project is paused. **Pause**, in **Project settings > Advanced**, interrupts the conversation and every running cloud thread, and it holds back messages, new threads, and scheduled task runs. Click **Resume** on the banner or in the Advanced section.

*I resumed, but my thread is idle.*
A paused thread continues when you send it a message after resuming.

*I paused, but one thread is still working.*
A thread on your computer isn't stopped by a pause. Click the laptop icon in its header and select **Disconnect**.

*I reconnected a connector (an MCP server on my claude.ai account), and a cloud thread hasn't noticed.*
Message the thread. It picks up an added or reconnected connector after the next message you send it.